In a chess-coaching app, the student keeps asking about openings while a summary of the lesson is prepared. When the summary lands, the developer's code checks the current length of the message list to decide what to replace, and it removes questions the summary never covered.

Background compaction on the Claude API (beta, header `compact-2026-09-04`) handles this with a count taken at the start. Send the compaction request with the history exactly as it stands, and record how many messages that request held. The history grows between sending the request and using its result, and the later swap has to leave that growth in place. In Python, the count is taken just before the request goes out:

```python
sent = len(history)
```

When a response with `stop_reason` `"compaction"` arrives, `sent` tells the app how many messages at the front of the history the block replaces.